Check your BAA's scope before protected health information (PHI) goes anywhere near a Claude workspace that retains data for 30 days. A Business Associate Agreement that covers PHI only under zero data retention (ZDR) rules out such workspaces, including the one set up for customers who aren't ZDR-eligible. When the model you need requires 30-day retention, the route to raise with your Anthropic account team is a separate HIPAA-ready organization. PHI waits until the account team says that organization is ready.